AI Fluency for Scientists (beta), from Claude Academy, has learners build three things:

- A workspace where Claude already knows their research, so they stop explaining it.
- An agent that finds the new papers in their field and reports to them every week.
- A five-task benchmark that shows whether a new model is better at their work.